**Diff, please: what's different between the first call and the one that continues it?**

Very little differs. A resuming request in Resumable Messages (beta) repeats the original request, and only the fields that are allowed to change may differ. In this Python SDK example, `paused` is the paused final message and `resumption` is its `stop_details.resumption`:

```python
if paused.content:
    messages.append({"role": "assistant", "content": paused.content})

with client.beta.messages.stream(
    model="claude-opus-5-6",
    max_tokens=32768,
    messages=messages,
    resumption={"type": "enabled", "token": resumption.token},
    betas=["resumption-2026-10-08"],
) as stream:
    resumed = stream.get_final_message()
```

`model`, `max_tokens` and `betas` match the first call. `messages` gains the complete assistant blocks, and `resumption` gains a `token` beside `"type": "enabled"`.